The `fallback` block in Resumable Messages, a beta feature of the Claude API, marks where another model takes over a refused turn. After this block, the new model starts again any text from the refused output that had no tool result after it, because that text isn't visible to it. The turn then holds an earlier copy of the text before the `fallback` block and the fresh attempt after it. Refused text that a tool result followed is visible to the new model.